`modernize-transform` and `modernize-reimagine` are two of the build commands in Anthropic's code-modernization plugin for Claude Code. `modernize-transform` produces a plan that the user approves, tests that pin the old behavior, an idiomatic rewrite, and proof in which old and new code run on the same inputs while a script compares them. `modernize-reimagine` produces a spec mined from the code, an architecture that is reviewed and approved, and then services scaffolded with executable acceptance tests.

```
modernize-transform <name> [module] [target-stack]
modernize-reimagine <name> [target-vision]
```